**`ip_allowlist_changes_disabled`**

`ip_allowlist_changes_disabled` is an HTTP 403 error code from the Claude API's beta Replace IP Allowlist endpoint, `POST /v1/organizations/ip_allowlist`. It means that Anthropic sets this organization's IP allowlist, so only Anthropic support can change it. Like the endpoint's other specific codes, it appears as the value of `error.details.error_code` in the response body. The endpoint can also return the general HTTP errors that any method can return.